**I'd assume building a coding agent for non-programmers is easier, since they probably want simpler things. Did Anything find that?**

Anything found the opposite: a non-technical audience raised the bar. Producing code was not enough. Its agent had to handle complex workflows reliably, fix its own errors across long building sessions and keep quality up the whole way through. In Anthropic's case study, co-founder Marcus Lowe said, "It was unclear how to go from simple tools to something much deeper." The way forward, he said, became clear once AI models reached "reliable instruction following, parallel tool-calling, and consistent tool reliability," which let Anything move from simple solutions toward supporting more complex product creation.